# Unfamiliar data in the Anthropic C# SDK: what review flags and what it permits

`REVIEW.md` in anthropics/anthropic-sdk-csharp draws a line between code that breaks on data it does not recognize and code that lets such data through.

| Pattern | Treatment |
|---|---|
| Code that fails on an enum member, union variant or field this version does not know | Important |
| A hand-written list of fields, variants or names that generated code also carries, where a missed member would cause a bug, with no tripwire test | Important |
| A new runtime check of an API response, a model's tool input included, where the code could go on without it | Important |
| A new runtime type check of input the caller's types cover, where the code could go on without it | Important |
| `JsonObject` reads and edits of wire events in `src/Anthropic/Helpers/Fallbacks` | Not reported |
| Reading a field through `RawData`, `TryGetProperty` or another string key | Not reported, under conditions |

The `JsonObject` code is accepted because those reads and edits keep fields this version does not model. String-key reads are accepted where the generated property would throw `AnthropicInvalidDataException` on an absent, malformed or unknown value, and where the code must not throw, as in streaming, middleware or fallback code.

For the two rows on new checks, idiom, robustness and a clearer error for a value that would fail anyway are all rejected as reasons. The rule does not cover a null check on an optional value, a value deciding a security or permission question, or a tool runner parsing a model's tool input into the tool's declared type. It also leaves out a read into an error body that may not be an object, where the read would otherwise throw, though the fields read still pass through as-is.